**Q: I assumed the Claude sidebar in Google Docs had its own admin panel for models and connectors. Where do I configure it?**

The sidebar takes those settings from your Claude organization. In Claude for Google Workspace, the beta extension for Google Docs, Sheets, and Slides, Claude admins control which connectors, skills, and models are available to members, and the sidebar inherits what they set.

Members pick a model from the model selector at the bottom of the sidebar, and the choices are the same models available to their plan in Claude. Connectors that the organization has enabled show up in the sidebar's + menu, and new ones are added at claude.ai. Who may install the extension is a different decision, and it belongs to Google Workspace admins.